**Q: Could someone show me a working Python call that defines an agent in Claude Managed Agents? I want one that debugs code and has shell and file tools.**

Use `client.beta.agents.create` from the Python SDK's beta namespace. An agent is a reusable config, so the call takes a name, a model, a system prompt and tools; a `metadata` dict is optional. The Claude Cookbook tutorial published on April 8, 2026 defaults the model to `claude-sonnet-5-5`.

```python
from anthropic import Anthropic

client = Anthropic()
agent = client.beta.agents.create(
    name="cookbook-iterate",
    model="claude-sonnet-5-5",
    system=(
        "You are a debugging agent. Your job is to make failing tests pass. "
        "Run the tests, read the failures, fix the code, repeat until green. "
        "Stop when every assertion passes."
    ),
    tools=[
        {
            "type": "agent_toolset_20260401",
            "default_config": {
                "enabled": True,
                "permission_policy": {"type": "always_allow"},
            },
        }
    ],
)
```

Here `agent_toolset_20260401` is the built-in toolset, which includes bash, read, write and edit, and `always_allow` skips confirmation before tool runs.